"Is it misspelled, or are we just not allowed?" asks a developer on a knitting-pattern translator after the Claude API answers a test call with a 404 `not_found_error`. The message starts with `model:` followed by the ID that he sent.

The response cannot settle the question. A model that does not exist and a model that the organization cannot use produce the same `not_found_error`, with a message that starts with `model: <id>`. The API does not reveal whether a model exists to callers who cannot use it.

The practical check is to list what the organization can use:

```
GET /v1/models
```

He can pick a model from that list for the translator. When the ID he tried is not one the organization can use, the 404 still leaves open whether it is a typo, a retired ID or a model unavailable to this organization.